`id-token: write` is a workflow permission that the Claude Code GitHub Action (anthropics/claude-code-action) requires when it uses the default GitHub App authentication. The Claude GitHub app needs the OIDC token in order to function, and this permission is required for OIDC authentication. A workflow that leaves it out gets OIDC authentication errors. The permission goes in the workflow's `permissions` block, for example next to `contents: read`:

```yaml
permissions:
  contents: read
  id-token: write # Required for OIDC authentication
```